The profile template in the Common Room plugin's contact-research skill (anthropics/knowledge-work-plugins) opens with this heading:

```
## [Contact Name] — Profile
```

Nine sections follow in a fixed order: Overview, Details, Scores, Recent Activity, Website Visits, Spark Profile, Segments, Account Context and Conversation Starters. Five of them are conditional. Scores, Recent Activity, Website Visits, Spark Profile and Segments appear only when Common Room returned that kind of data. Spark is Common Room research that gives professional background, influence signals and a persona.